**Q: So here's my situation: our appliance-manual bot uses Claude and people expect real prose answers, like "hold the reset button for a few seconds." How do I keep written answers within bounds?**

Limit the sources and verify the replies. When a non-promptable product on Claude Platform (one that enforces limits on what end customers can send or see) replies in sentences, Claude should answer only from content that you control, which here means your appliance manuals.

Use citations to check each reply against that content. The order matters: the check happens before you display the reply to the customer, and it covers every reply.

One constraint affects the design. Citations can't be combined with structured outputs in one request.